**Does the plugin marketplace lookup get its own 300 requests a minute? Our other plugin jobs run at the same time.**

It doesn't have a separate allowance. The Get Plugin Marketplace endpoint (`GET /v1/organizations/plugin_marketplaces/{marketplace_id}`) is limited to 300 requests per minute, and all Plugins API `GET` and validation requests share that limit. Any of your jobs that make those requests draw from the same 300.

The count belongs to an organization: the one in which the key was created. When a key has no organization of its own, the limit is that of the parent organization. The Plugins API is part of the Claude API and is available to Claude Enterprise organizations only.